**Is there a rule of thumb for when automatic caching on the Claude API is enough and when I need to place breakpoints myself?**

Start multi-turn conversations on automatic caching, the top-level `cache_control` field. It gives you a breakpoint on the latest turn with no marker bookkeeping in your code. Move to explicit `cache_control` markers on content blocks in five situations:

- The prompt ends in content unique to each request.
- Sections change at different frequencies, so you need several breakpoints.
- One block needs a 1-hour TTL and another a 5-minute TTL.
- A single turn appends more than 20 positions, which can outrun the cache lookback.
- The model or platform lacks automatic caching and rejects the top-level field.

Where automatic caching is available, explicit markers can be used in the same request.